`anthropic.NewBetaCacheControlEphemeralParam()` supplies the `cache_control` value for prompt caching of tool output under the Go SDK's beta tool runner for the Claude API. Assign it to the `CacheControl` field of an inner content block that your handler returns. The inner block is the place for it because the runner exposes no hook for modifying the outer `tool_result` block.

```go
return anthropic.BetaToolResultBlockParamContentUnion{
	OfText: &anthropic.BetaTextBlockParam{
		Text:         fmt.Sprintf("Found 3 documents matching: %s", input.Query),
		CacheControl: anthropic.NewBetaCacheControlEphemeralParam(),
	},
}, nil
```